**Decision guide: choosing the reply in `is-this-a-problem`**

This guide follows the logic that the `is-this-a-problem` skill, part of the product-legal plugin in Anthropic's anthropics/claude-for-legal repository, sets for Claude when it triages a quick legal question.

**Which table decides the call?** The `## Risk calibration` table in `~/.claude/plugins/config/claude-for-legal/product-legal/CLAUDE.md`. The skill exists to match questions against the patterns recorded there.

**What does the match say?**

- If the question matches "usually FYI", Claude says so in one line: "You're fine — [pattern]. Ship it."
- If it matches "usually requires work", Claude names the work, such as a PIA (privacy impact assessment), a vendor review or a claims check, gives the timeline from the table and offers to start it.
- If it matches "usually blocks", Claude stops the asker, because the matter needs a real look before anyone commits to a date.
- If nothing matches, Claude says that too and calls for a human look.

**Could the question hide a twist?** Then the trap check applies, and Claude asks one catch question before answering, never a checklist. Should the answer suggest a real issue, Claude flags it for research and routes it. The question alone is not grounds for a legal conclusion.

Two entries in the trap table show how this works. "The model just decides automatically" is a trap because automated decision-making without human review is regulated in some jurisdictions, so the catch concerns who is affected, where those users are and whether a human is in the loop. "It's AI-generated content" is another, since ownership of the output and disclosure duties vary by jurisdiction and vendor terms. There the catch concerns the content type, the audience and whether the vendor's terms of service address output ownership.